Morning surf forecasts for a coastal tourism site are written by a Claude agent that's about to be retired. The engineer has its successor ready and is deciding at what point the old definition can leave the Terraform code without taking the deployments with it.

With the Anthropic Terraform provider, the old agent's resource block stays through the first apply. That apply carries three changes:

- a resource block for the new agent
- each deployment's `agent` argument pointed at the new agent, with `version` changed too where the argument sets it
- `deletion_protection = false` on the old agent

Only when that apply has succeeded does she delete the old block and apply again. Removing it earlier would permanently archive the old agent's deployments, an effect that the plan doesn't show, because Terraform destroys the old agent first by default.